Hundreds or thousands of systems might be attacked by agentic adversaries while one human analyst reviews one alert. Exploits that surface within hours of a patch likewise outpace any response process that takes days. These two warnings come from Anthropic's Zero Trust for AI agents guide, which uses them to argue that protecting the agents a team deploys is not enough. By the guide's account, that protection is half the work, and security operations fast enough to face AI-accelerated attackers make up the other half.